`claude_code.token.usage` is a metric that Claude Code exports through OpenTelemetry, and it serves usage monitoring across an organization. Its data can be split along several dimensions: the token `type`, the user, the team, the model, and the attributes `skill.name`, `plugin.name` and `agent.name`. Grouping by `plugin.name`, for example, shows token usage per plugin, while grouping by model separates usage between the models in use.